**Big picture of a batch job before I design the class**

*Sketching a C# service around Claude's Message Batches API. What are the steps, start to finish?*

Plan for three calls, all on `client.Messages.Batches` in the Anthropic C# SDK, made in this order. `Create` submits your requests. `Retrieve` checks the batch's status, and you repeat it until processing has ended. `ResultsStreaming` then reads the outcome of each request.

```csharp
// batchParams is a BatchCreateParams holding your requests
var batch = await client.Messages.Batches.Create(batchParams);

while (batch.ProcessingStatus != "ended")
{
    await Task.Delay(TimeSpan.FromSeconds(60));
    batch = await client.Messages.Batches.Retrieve(batch.ID);
}

await foreach (var item in client.Messages.Batches.ResultsStreaming(batch.ID))
{
    Console.WriteLine(item.CustomID);
}
```

The second and third calls both take `batch.ID`, which comes from the object the first call returns.